The fraud-detection skill in Anthropic's Claude for Healthcare plugin is a retrospective sweep and a lead generator for an SIU (special investigations unit). It is not a real-time edit engine, and it is not a pre-pay claims editor. It also makes no determinations: every output it produces is an indicator that calls for human investigation.